Anthropic's guide "The AI Investment Firm" recommends that private equity firms first use Claude for data-room reading, the deal model, and the investment-committee memo. It names two processes specific to private equity. The first is portfolio monitoring across companies, and the second is bringing the firm's playbook into the portfolio companies.